Priya leads a small engineering team at an outdoor gear retailer. Her team already builds on the Claude Agent SDK, and she wants a customer-facing shopping assistant without writing the agent loop herself or rewriting the prompt and tools from scratch.

Anthropic's `anthropics/commerce-agents` repository on GitHub has a package for this: `shopping_agent_sdk`, in the directory `shopping-agent/runtime-agent-sdk`. It runs the repository's shopping agent, the agent a business embeds in its app for customers, on the Claude Agent SDK. The work is split in two. The SDK runs the loop, caching and skill loading. The package supplies the static prompt, skills, tool contracts and executor, and these are the same ones that the sibling `runtime-messages-api` directory uses. It also adds a console, so Priya can chat with the agent from a terminal before wiring it into her app.